**Can a dream update my existing memory store instead of making a new one?**

*When I create a dream, I'd like the result to land in the memory store I passed in. Is there any control over where the output goes?*

There is. Version 1.23.0 of the Anthropic CLI (`ant`), released 2026-08-13, added `output_behavior` to dream creation. It chooses between two outcomes: creating a new memory store, or updating the input store in place. The second outcome is the one you're describing, and it changes the store that you supplied as input.

Dreaming itself had been supported since version 1.17.0 (2026-07-10), but versions 1.17.0 through 1.22.0 lack `output_behavior`, so you need 1.23.0 or later to make the choice.